**To count responses served by my backup model for `claude-fable-5-2`, I check for `fallback` content blocks. That's enough, isn't it?**

It misses cases. With server-side refusal fallbacks (Claude API beta `server-side-fallback-2026-07-01`, which re-runs a declined request on another model), sticky turns carry no `fallback` block. The served-by signal is a `fallback_message` entry in `response.usage.iterations`, which covers those turns too.

The fallback model can refuse as well, so also confirm that `stop_reason` isn't `"refusal"`. In the Python SDK:

```python
fallback_ran = any(
    entry.type == "fallback_message" for entry in response.usage.iterations or []
)
if fallback_ran and response.stop_reason != "refusal":
    print(f"Served by {response.model}")
```

When both conditions hold, `response.model` names the model that served the response.